Most empty-result problems in S&P Global funding queries can be prevented by one early step, according to the funding-digest skill in the S&P Global plugin of anthropics/financial-services. All candidate companies go into one `get_info_from_identifiers` call, which copes well with large batches, before any funding tool is used. Each result is then triaged by whether the identifier resolved and by the value of its `status` field. The skill calls this the cheapest and most reliable way to catch problems early and numbers it Rule 0.